**Our ingestion job validates each Compliance API activity against a fixed enum and throws on anything else. Reasonable design?**

That design breaks as soon as a new activity type ships. The Activity Feed (`GET /v1/compliance/activities`) already produces hundreds of distinct types, and your handler should expect more. Pass through any `type` or `actor.type` value that you don't recognize, and ignore fields that you didn't expect. In Python, with your own `handlers` dictionary and `store` function, the pattern looks like this:

```python
def handle(activity):
    handler = handlers.get(activity["type"])
    if handler is not None:
        handler(activity)
    store(activity)  # unrecognized types pass through
```

Treat the nested `actor.type` discriminator the same way, so that an unfamiliar actor doesn't stop the job.